**Which schema errors are worth retrying?**

*I'm writing retry rules for Claude structured outputs and currently back off on 400, 429 and 529 alike. Should they be handled the same way?*

Split them into two groups. A 400 that rejects your schema calls for changing the schema: remove the unsupported features, along with any nonstandard keyword that the error names. Most SDK helpers can transform a schema that uses unsupported constraints, which can save you manual edits.

A 429 or 529 that arrives before Claude runs is the kind to retry later. The Claude API can return those two errors while it compiles a JSON output schema, so keep your backoff for them and take the schema 400 out of the retry rule.